`Unrecognized Content-Security-Policy directive 'webrtc'.` is a console error that a developer can ignore while debugging a website embedded in an MCP App in Claude. This error, and others like it, comes from Claude's own frames. The messages that do explain why a site failed to load in the view's `<iframe>` are the ones that name `frame-src`, `frame-ancestors`, `X-Frame-Options` or `frameDomains`.